**marketing-claims-review covers words only**

The marketing-claims-review skill, from the product-legal plugin in Anthropic's claude-for-legal repository, reviews words and does not review design or imagery. It makes one provision for visuals: if an image implies a claim, Claude is told to flag it. The example given is a competitor logo with a red X through it. Even then, the skill holds that visual review is a human judgment.